**IFTTT in the Claude marketplace**

IFTTT has a listing in the Claude marketplace at claude.com/marketplace/plugins/ifttt. Its tagline reads "Connect, control, and automate 1,000+ apps with IFTTT". The page carries an "Add to Claude" link, which opens in a new tab, so a user who wants the IFTTT integration can add it to Claude from the listing itself.